**Script or no script? Breaking Claude Academy completions down by department**

*My manager wants Claude Academy completions per department, and I'd like to know if that justifies an integration.*

It does. Matching completed courses with your own list of teams or departments is one of three uses for the Admin API's Claude Academy enrollments endpoint, where an enrollment is one member's record in one course. The other two are showing completed courses in your learning management system and recognizing members who earn a badge.

If your manager only wants to look at the organization's report, skip the code and open **Org reports** in Claude Academy. The endpoint is available only to Claude Enterprise organizations, and not to those with HIPAA readiness enabled.